With the Rate Limits API, a program can both inspect and adjust rate limits on Claude Platform. Inspection covers two levels: the current rate limits of the organization and those of its workspaces. Adjustment covers workspace rate limits, which the API can set. A workspace limit cannot raise the limits of the organization that the workspace belongs to.